The PayPal MCP server, a Model Context Protocol connector that can be added to Claude from the Claude marketplace, lists two shipment tracking tools. One is `create_shipment_tracking` and the other is `get_shipment_tracking`. They sit in the same tool list as the server's tools for products, disputes, invoices, orders, refunds, transactions and subscriptions.